A `session.metadata` value that reaches your assertion callback is whatever the API caller wrote. If a caller put a `team` key on a session, for example, compare its value with your own records before relying on it. A self-hosted Claude Managed Agents server includes such values in the callback's request body when it obtains short-lived model gateway credentials under `inference.credentials.supplier: oauth_exchange`. The keys that it sends are the ones listed in `inference.credentials.assertion.forward_metadata`.